Students of a sailing school should see a labeled link under each knot-tying answer. The developer planned a lookup table to recover lesson names and addresses, but the response already carries both.

When lessons reach the Messages API as `search_result` blocks with citations enabled, each citation to them has `type` set to `"search_result_location"`, without exception. It also repeats the `source` and `title` from the original block:

```json
{
  "type": "search_result_location",
  "cited_text": "A bowline forms a fixed loop at the end of a line.",
  "source": "https://lessons.example.com/bowline",
  "title": "Tying a Bowline",
  "search_result_index": 0,
  "start_block_index": 0,
  "end_block_index": 1
}
```

The two fields differ in type. A citation's `source` is always a string, holding whatever was sent, whether a URL or an internal identifier like `kb://article-1234`. Its `title` may be a string or null, so the link label needs a fallback, for example showing `source` when `title` is null.